Several times a day, Dmitri pastes the same long set of instructions into Claude Code to tidy up his team's old pull requests. He keeps the text in a notes file and sometimes forgets to run it at all.

The Claude Code team suggests experimenting with turning common workflows into a skill plus a loop. A skill is a repeatable workflow checked into `.claude/skills/<name>/SKILL.md` and shared with the team. `/loop` is a bundled skill that schedules a recurring task locally, for up to 3 days at a time.

Dmitri moves his instructions into a `SKILL.md` file under a skill folder, then starts the skill on an interval with `/loop <interval> /<command>`. One of the team's own examples shows the shape, closing out stale PRs every hour:

```
/loop 1h /pr-pruner
```

The skill replaces his notes file, and the loop replaces his memory.